A developer at a construction project management vendor is scripting client setup. She treats the step that flags a client as qualified for Anthropic's added safeguards as a simple toggle and plans to flip it at signup, discarding the check results.

Marking a user profile as eligible for Enterprise Frontier Safeguards (EFS) on Claude Platform is a statement to Anthropic. By marking a client, the vendor declares two things: it established the client's eligibility in the way the EFS terms require, and it holds the required records. Anthropic might audit those records.

Her script should therefore mark a profile only after the eligibility check has passed. It should also retain whatever records the EFS terms require, so the vendor can produce them if an audit comes.